**When a plugin won't install on claude.ai or in Cowork**

A plugin can work in Claude Code and still fail to install for users on claude.ai or in Cowork, even when an organization distributes it through claude.ai organization settings. One cause is the folder that Claude Code uses for plugin executables. Both claude.ai and Cowork decline any plugin that contains it at the top level, so an author targeting those users should check the plugin root for a `bin/` directory.